# Design note: storing per-group project metrics from the Claude API

**Context.** A dashboard shows chat project activity by RBAC group. Its data comes from Get Chat Project Usage (`GET /v1/organizations/analytics/apps/chat/projects`), which requires a Claude Enterprise plan and a key with the `read:analytics` scope.

**Keys.** Rows are keyed on `project_id` (`claude_proj_...`) and `rbac_group_id`. The display fields `project_name` and `rbac_group_name` are stored as labels only. `rbac_group_name` turns null when a group is deleted or its name cannot be resolved, while `rbac_group_id` remains stable. The group id is returned only when the request sends `group_by[]=rbac_group_id`, and likewise `user_id` only when grouping by `user_id`.

**No totals across groups.** Grouping by `rbac_group_id` credits a user to each group they held at any moment of each covered UTC day. Group rows therefore overlap and can sum above org-level totals. The dashboard takes its overall figures from an ungrouped request.

**No totals of daily distinct counts.** Weekly and monthly views make their own range request with `starting_date`, which enables rollup mode. In that mode the API sums addable counters across days but avoids summing a distinct count wherever that could double-count. A field's range value may be recomputed exactly, approximate (typical error under 2%), null, or an exact per-day sum for creation-event counts, whose daily values cannot overlap.

**Metric columns.**

- `message_count` is the number of messages sent in the project on the requested day.
- `distinct_user_count` is, for a range, an exact distinct count over the window, so adding stored daily values is no substitute.
- `distinct_conversation_count` must be nullable, because aggregated rows return null where the distinct count cannot be computed. The dashboard shows null as unavailable, not as zero.